A rate limit group is the unit that a workspace update changes in Claude's Rate Limits API (Admin API), so the new limits reach every model in that group. The `models` list on the group's entry shows which ones those are, and it can include models the `display_name` leaves out. An entry named Claude Opus 5.5 with this list covers Claude Opus 5.6 as well:

```json
"models": ["claude-opus-5-5", "claude-opus-5-6"]
```

Setting workspace limits is not possible on Claude Platform on AWS.